Pay-as-you-go overage usage has its own details in a Python Agent SDK `RateLimitEvent` message, found on the `RateLimitInfo` object that the event carries. Where overage is applicable, its state (`"allowed"`, `"allowed_warning"` or `"rejected"`) is in `overage_status`. The overage window's reset time is a Unix timestamp in `overage_resets_at`. If status is `"rejected"`, the reason overage is unavailable is a string in `overage_disabled_reason`. Each of the three defaults to `None`.

```python
def show_overage(info: RateLimitInfo) -> None:
    print(info.overage_status)
    print(info.overage_resets_at)
    print(info.overage_disabled_reason)
```